`usage` is the field on a Claude Managed Agents session, returned by `GET /v1/sessions/:id`, that reports input, output and cache tokens, `list_cost` in whole cents, and `active_seconds`. The launch-your-agent skill's API reference says to read it after each run. It also lists rate limits of 300 creates per minute and 1,200 reads per minute per organization, and advises archiving finished sessions and never leaving one `running`.